The Message Batches API is the Claude Platform feature for submitting a group of Messages API requests together. Used with PDF support, which lets Claude read the text, charts and tables in a PDF, it allows a developer to process many PDFs in one request. It is one of the approaches suited to high-volume document processing on the Claude API.